**I'm new to this. If I start a Claude Code session in the cloud, can it actually touch files on my laptop, or is it stuck in the cloud? And does my laptop need anything running?**

A Claude Code cloud session can reach your laptop. According to Anthropic's Claude changelog entry of November 30, 2026, cloud sessions can work with files and run commands on your own computer. The condition is that the Claude desktop app has to be open and connected on that computer. Anthropic released this as a research preview on the Pro, Max, and Ultra plans, on macOS and Linux, and you have to turn it on in the desktop app first.